`output_format=` accepts only a type in the Anthropic Python SDK v1, for example a class named `Order`. The rule covers `messages.parse()`, `messages.stream()`, `messages.count_tokens()`, `beta.messages.parse()`, `beta.messages.stream()` and `beta.messages.tool_runner()`. Three of them, `messages.stream()`, `messages.count_tokens()` and `beta.messages.stream()`, also took a raw schema dict there in 0.x. That form now raises a `TypeError`, and the dict belongs in `output_config` under `format`.

```python
client.messages.count_tokens(..., output_format=Order)
client.messages.count_tokens(..., output_config={"format": {"type": "json_schema", "schema": {...}}})
```